**Working out context size after a server-side tool loop**

After a request to the Claude API's beta Messages endpoint (`POST /v1/messages`) has run through several turns of server-side tool use, you may want to know the size of the context window or how token use grew from turn to turn. Both answers come from the per-iteration breakdown in `usage.iterations`. Filter it to the entries whose `type` is `message`, which represent model sampling iterations. Compute the context size from the final one of those, and compare them in sequence to follow token accumulation across the loop.